A backend developer keeps hearing teammates say that chat-style AI arrived simply because computers got faster and data got bigger. He recalls that a new design idea also mattered, but he cannot name it when the topic comes up at lunch.

The name he is missing is the transformer architecture. It is an algorithmic breakthrough that helped make large language models (LLMs) like Claude possible. His teammates are partly correct, since vast training datasets and powerful computing were also part of what enabled these models. Their account just leaves out the algorithmic side, where the transformer architecture belongs.

Claude Academy covers this in its AI Fluency Framework Foundations course. The video in the "Generative AI fundamentals" lesson presents the transformer architecture as one step in the technological journey behind LLMs like Claude.